A company controller only has time to spot-check a sample of employee spending each month, and she suspects that odd charges hide in the rest. She asks whether any finance platform looks at all of it and says what to do about the oddities.

Brex, a financial platform, uses Claude to power its AI anomaly detection, which looks for unusual transactions. According to Anthropic's October 30, 2025 article "Building AI agents for financial services", it reviews 100% of transactions. It proactively groups related expenses, flags policy concerns and provides explanations with recommended actions. The article describes this as "critical aircover for financial professionals". For the controller, the relevant points are that every transaction is reviewed and that explanations and recommended actions come with the review.